**Can an enum in a Claude structured outputs schema hold objects?**

*I want Claude to pick one of three preset config objects, so I listed the objects inside `enum`. The API refused it. Why?*

Complex types inside an enum aren't supported, and the Claude API returns a 400 error for them. In structured outputs, where Claude's JSON follows your schema, `enum` and `const` take only strings, numbers, booleans or nulls. The output matches those values exactly.

One way around it is to name each preset with a string and look up the full object in your application:

```json
{ "type": "string", "enum": ["small", "medium", "large"] }
```

Keep in mind that some schema rules differ on Claude 5.5 and earlier models.